**ppt-template command, financial-analysis plugin: what argument, and which tools?**

The argument is the path to a PowerPoint file, either `.pptx` or `.potx`. The allowed tools are Read, Write, Bash and Glob. Both are declared in the header of the command's file in Anthropic's anthropics/financial-services repository on GitHub:

```yaml
argument-hint: "[path to .pptx or .potx file]"
allowed-tools: ["Read", "Write", "Bash", "Glob"]
```

The file at that path is the template from which the ppt-template command builds a reusable PPT template skill, and those four tools are the full list that the command allows.